**Plugin install without git or npm. Possible in Claude Code?**

It is, through the `archive` plugin source, which Claude Code 2.1.224 added on August 7, 2026. A plugin source is where Claude Code gets a plugin from, and the `archive` type installs the plugin from a zip file fetched over HTTPS. Neither git nor npm is needed, so it suits a machine that has neither tool installed.

The release also made SHA-256 pinning available for this source. Pinning is optional: you can tie the plugin to the SHA-256 hash of a particular zip or leave the hash out. `claude --version` shows whether your install is 2.1.224 or newer.